**Troubleshooting: Input Tokens Stay High in a Claude API Tool-Calling Agent**

**Symptom.** After a tool returns its data, responses show very large input token counts, even when Claude writes little.

**A recorded case.** The regular tool calling run in the Claude Cookbook tutorial on Programmatic Tool Calling (November 24, 2025), a Python example using `claude-sonnet-4-6`, showed this behavior. Its budget-check response came to 52,034 tokens, of which 51,744 were input and just 290 were output. The response after it read another 52,533 input tokens.

**Cause.** With regular tool calling, whatever a tool returns is delivered to the model's context and counted as input. In the tutorial, the mock `get_expenses` function returns every expense line item for an employee in a quarter, which can mean several hundred records with extensive metadata on each.

**Diagnosis.** List each response with its stop reason and token counts. The stop reason `tool_use` marks a response in which Claude is asking for tools to be run, while the closing text-only answer in the tutorial run ended with `end_turn`. Find the `tool_use` response that comes just before the jump in input, because its tool requests identify the results to examine. In the tutorial run, that response held the `get_expenses` requests. The expensive budget-check response also stopped with `tool_use`, so the agent paid for a large input before the final answer began.

**Fix.** Consider Programmatic Tool Calling (PTC). Claude writes code that runs in the Code Execution environment, invokes the tools there, and strips out irrelevant content before it enters the context window. PTC can help with third-party APIs and tools that cannot be modified directly. The tutorial requires Python 3.11 or higher and the Anthropic Python SDK >= 0.72.